The Adversity Playbook is the three-page output of the Adversity Response Planning skill in Anthropic's Bio-Research plugin. Page 1, Anticipated Crises, is a table with columns for crisis, likelihood, impact, timeline and growth opportunity. Page 2, Upgrade Strategies, covers each high-priority crisis with a description of the crisis, a fix strategy, an upgrade strategy, an alternative path if the fix doesn't work, and its ensemble position, meaning how it fits in the project family. Page 3 sets out Resilience Rituals.